`enabled` is a per-tool setting in Claude Managed Agents. For `web_search` and `web_fetch`, the recommended value is `enabled: false` whenever the job has no need for the web. The setting is written on the tool's `configs` entry in the agent toolset, alongside the two domain lists, `allowed_domains` and `blocked_domains`. It is not part of the environment's `networking` block, which holds the network policy and fields such as `allowed_hosts`.